A team lead wants a record of stopped turns in Claude Code, but only those halted by automation rather than by teammates pressing keys. She expected to filter lines out of a log afterwards.

Claude Code can filter first. The `Interrupt` hook event, available in v2.1.335 or later, runs when an interrupt ends Claude's turn in the main conversation. Along with the common input fields, the handler receives `source`, `reason`, and an optional `via`.

Filtering works on `source`: set the hook's `matcher` to one of its values, which are `user`, `session`, and `system`. For stops caused by a hook, plugin, permission check, or service, she sets `"matcher": "system"`. If she later wants every source recorded, she removes `matcher`, and the hook runs for all of them. Her script should allow for `via` being absent.